**I thought organization webhooks were API-only. Is there really no UI for them?**

There is one, for some event types. If your organization role is `admin`, the Claude Console lets you manage endpoints for encryption key events and customer-owned storage events as an alternative to the Admin API. Open the Webhooks page at platform.claude.com/settings/webhooks and choose the **Organization** tab.

Be ready to copy the signing secret, the value your receiver uses to verify delivery signatures. The Console displays it a single time, at the moment you create an endpoint or replace its secret. Organization webhooks are in beta on the Claude API, and your organization must have them turned on.